**`ActionResult` (Claude Agent SDK email agent demo, proposed update)**

`ActionResult` is the TypeScript type for an action's result in the Claude Agent SDK email agent demo. In the undated UI state proposal, `success` and `message` are required, while `data`, `suggestedActions`, `refreshInbox` and `components` are optional. The new field is `components`, an array of `ComponentInstance` objects (each with `instanceId`, `componentId` and `stateId`), through which an action returns component instances.

```typescript
interface ActionResult {
  success: boolean;
  message: string;
  data?: Record<string, unknown>;
  components?: ComponentInstance[]; // NEW
  suggestedActions?: ActionInstance[];
  refreshInbox?: boolean;
}
```